A freelance pitch-deck designer sees a presentation plugin for Claude and asks two practical questions before trying it on a client job: what does she have to sign in to, and what will each deck draw on?

For Plus AI MCP, a plugin on the Claude marketplace that creates and edits PowerPoint presentations from Claude, the first step is to connect a Plus AI account. The listing then states two conditions: "Presentation creation and editing require eligible account access and use your Plus AI credits." Connecting an account is therefore necessary, but that account also needs eligible access before it can create or edit decks. Both kinds of work consume credits, and the credits are her own Plus AI credits. Revising a client's existing deck uses them, as does building a new one.